**Should I archive a thread that finished its part of a run?**

No action is needed. When an agent in Claude Managed Agents (beta) starts a workflow run, meaning a background execution of its multi-agent program, archiving that run's threads is the server's job. Trying it yourself fails for as long as the run is open, and an idle run blocks the attempt the same way a running one does. Only a thread the server archived beforehand escapes the refusal. For the others, the response is a 400 whose error code is `"workflow_run_open"`.